**On Claude Fable 5.2, is the 1-hour cache still the best answer for users who pause 15 minutes?**

*That's what we've always done for chat sessions, and I planned to carry it over.*

Usually not. On Claude Fable 5.2, Claude Fable 5.1, Claude Mythos 5.2 and Claude Mythos 5.1, a keep-alive tends to be cheaper for gaps of 5-60 minutes. A keep-alive means staying on the 5-minute TTL (time to live) and re-sending the previous request with `max_tokens: 0` before the entry expires.

The reason is price. Prompt cache reads on these models cost 0.025× base input, so a read is almost free and a miss is far more expensive relative to a hit. The keep-alive beats the 1-hour TTL's 2× write unless pauses regularly approach an hour.